When many user messages share one content moderation prompt for Claude, each needs a label that the reply can refer to. The batch pattern numbers them by index with Python's `enumerate` and builds two strings:

```python
unsafe_category_str = "\n".join(unsafe_categories)
messages_str = "\n".join(
    [f"<message id={idx}>{msg}</message>" for idx, msg in enumerate(messages)]
)
```

Both strings are inserted into the prompt's f-string:

```
<messages>
{messages_str}
</messages>

<categories>
{unsafe_category_str}
</categories>
```

Unsafe category names therefore appear on separate lines within `<categories>`, while every message sits in a `<message id=...>` tag within `<messages>`.